**Where each SDK client writes the user profile ID**

The SDK client for the Claude API places a user profile ID, which identifies the end customer behind a request, in the `anthropic-user-profile-id` header. Amazon Bedrock doesn't read that header, so this client shouldn't be used to send IDs there. The latest SDK client for `bedrock-mantle` (Claude in Amazon Bedrock), named `AnthropicBedrockMantle` in Python, puts the ID in the request body as `user_profile_id`, which is the location Bedrock uses for attribution.